**Who hosts, and when a password is needed, in Zoom web video**

Host status is decided by the token: the user with `role=1` in their JWT is the host. Whether anyone needs a password depends on that host, since a password the host sets becomes mandatory for every user. The first person to join, which happens through `client.join()`, is what starts things running. The Zoom plugin's video-sdk skill in Anthropic's knowledge-work-plugins repository states these three rules for sessions in the Zoom Video SDK for Web.